**`timeout` defaults: two limits in the Anthropic Python SDK**

The `timeout` option of the Anthropic Python SDK relates to two separate default limits, and the kind of request decides which one applies. For a non-streaming request to the Claude API, the default is 10 minutes, after which the request times out. For a stream that has already started, the default is 5 minutes, measured as time without receiving any data, after which the stream fails. Both figures are defaults that apply when the application has not configured `timeout` itself.